**`spring-ai-starter-mcp-client`**

`spring-ai-starter-mcp-client` is the artifact for Spring AI's MCP Client Boot Starter, published under the groupId `org.springframework.ai`. It gives a Java application an alternative to constructing a Model Context Protocol (MCP) client manually with `McpClient`. To use it, create a new boot starter application and add this Maven dependency:

```xml
<dependency>
    <groupId>org.springframework.ai</groupId>
    <artifactId>spring-ai-starter-mcp-client</artifactId>
</dependency>
```

The server side has a similarly named but separate artifact, `spring-ai-starter-mcp-server`.